`created_at` on a Security posture activity from the Compliance API Activity Feed records when the event happened; for an `attested` action, it is when the person attested. A security information and event management (SIEM) alert does not have to key on it. The alert can use the time at which the integration stored the activity instead. That matters because these activities can become queryable late, with a `created_at` already in the past. Anthropic's page "Detect changes in Security posture" describes alerting on the stored time.